**My payload is already serialized bytes, and I want plain bytes back. Will the generic `Post` method on the Anthropic Go client cope, or must I define structs?**

Bytes work on both sides. For undocumented endpoints, the Anthropic Go SDK's `client.Post(ctx, path, params, &result)` accepts four kinds of `params`: an `io.Reader`, a `[]byte`, an `encoding/json` serializable object, or a "...Params" struct defined in the library. The `result` also has four forms: a `[]byte`, an `*http.Response`, an `encoding/json` deserializable object, or a model defined in the library.

```go
params := []byte(`{"my": "object"}`)
var result []byte
err := client.Post(context.Background(), "/unspecified", params, &result)
if err != nil {
	panic(err)
}
```

The path above is a placeholder, and `result` is passed by address.